**Three commands to bring Slack into the Claude Code CLI**

To give the Claude Code CLI access to a Slack workspace, a user runs three shell commands in order. The first makes a local copy of the plugin's repository, the second enters it, and the third launches `claude` with that folder as the plugin directory.

```bash
git clone https://github.com/slackapi/slack-mcp-plugin.git
cd slack-mcp-plugin
claude --plugin-dir ./
```

This local-clone method is how the Slack plugin, a partner-built listing in Anthropic's knowledge-work-plugins repository, is installed for Claude Code.